To tell how a query ended in a `/math-proof:siege` run of the math-proof plugin, look for a re-run status first, because it takes precedence over the original one when it exists. Both appear on the same line: the base entry reads "query | status | abstract", and a query that was run again has "| re-run: status | abstract" after it. The file holding these lines is `DIR/index.md`, where `DIR` is the run directory.